**Troubleshooting: a sign-in with Claude doesn't complete**

This entry applies to signing in with Claude, the Beta Service in which users log in to your connector, app, or website with a Claude account through Claude Platform OAuth. Endpoints, parameters, and behavior can change while the beta lasts.

**Your server gets an error during the flow.** A sign-in is an OpenID Connect authorization code flow, in which your app swaps a returned code for a signed ID token. Look the error up in the reference titled "OAuth endpoints and parameters." Besides errors, it documents the endpoints and client authentication, so the same page lets you confirm that your app calls the right address and authenticates the way the platform expects.

**Test users get in, but nobody else does.** The app is probably still in testing, the state every new app begins in. Publish it, and Anthropic reviews it before other people can sign in.

**Continue with Claude doesn't appear for your connector.** This dialog box is off for your listing until you ask Anthropic to turn it on. Certain people never see it, such as members of Claude Enterprise organizations and people on the Claude mobile apps.

**A user who signed up with Claude can no longer log in.** Some people in Claude Enterprise organizations can't use this sign-in, regardless of how they signed up. Provide another login method on every account.

**A proposed fix has your desktop, mobile, or CLI app poll your back end for the result.** Reject it. When such an app waits for the sign-in's result and gets it from your back end, someone else could sign in as your user.